**Who controls auto-update for Claude Code plugins?**

*I'm looking for the field in my plugin that forces everyone onto the newest version. Where do I turn on auto-update as the author?*

That switch belongs to your users. In Claude Code, auto-update is a setting on the user's side, and it applies per marketplace (the JSON catalog that lists plugins and where to fetch them). When it is active for a marketplace, new plugin versions are fetched in the background.

What your users get depends on how you distribute. Through your own marketplace, automatic updates are off, and users update with a command, `claude plugin update`. Through Anthropic's directory, users get updates automatically once the version you push is published. If you sent a folder or `.zip` with no marketplace, there are no automatic updates at all.